**Q: I store the Compliance API effective settings response per linked organization, and I've been labeling `api_keys` as "this org's keys". A colleague says that's wrong. Is it?**

Your colleague is right in the usual case. The `api_keys` array lists every Compliance Access Key configured for the parent organization, so whichever linked organization you query, the array comes back the same. Storing it per organization duplicates one parent-level list, and summing across organizations would overcount your keys.

There is one exception. When the key is for one organization, the array lists only that organization's keys. Label the data according to which kind of key made the call, and with a parent-level key keep a single copy.